Each state a risk can be in calls for a different record. If the risk has gone away, write down how (Resolved). If someone is actively managing it, name that person and the mitigation plan (Owned). If the team knows about it and chooses to go ahead with no mitigation, record the rationale (Accepted). If actions have brought it down to an acceptable level, note what was done (Mitigated). The initials spell ROAM, the risk framework described in the stakeholder-update skill of Anthropic's product-management plugin.